**"Guide, not a wall": how the hill-climb budget works**

"Guide, not a wall" describes how `/claude-api hillclimb` treats the budget set for improving a Claude-powered app through repeated eval rounds. Approaching the limit does not force an abrupt halt. Two conditions justify telling the user and offering an extension: the score is still climbing, or an obvious idea has not been tried. The extension is an offer, and how many rounds to run remains the user's call. Apparent climbing where confidence intervals still overlap points to a plateau instead.